Suppose a response from the Claude API is truncated with the stop reason `max_tokens`, and C# code changes the tool runner's parameters in the hope of another request. The loop ends anyway. In the C# SDK, the beta tool runner (the helper that automates the tool call and tool result cycle) exits after every stop reason outside the set `tool_use`, `pause_turn` and `compaction`, whether or not its state was changed. The rule that follows is to check `message.StopReason` first and to call `SetParams()` or `PushMessages()` only when the value is `tool_use`.